**Retrying an MCP tunnel token switch on Docker Compose**

Once you have fixed whatever made the second tunnel client fail, the connect token switch for a Claude Enterprise MCP tunnel is repeated in full. It doesn't resume from the point of failure. Recovery may have put the old token back on disk, and the second client reads whatever is stored. Begin at the opening step, **Store the new token**, which places the new token in `data/connect-token`.